**`claude mcp list`, `get`, `remove`, and `/mcp`**

Claude Code offers four commands for managing MCP (Model Context Protocol) servers that are already configured:

```bash
# List all configured servers
claude mcp list

# Get details for a specific server
claude mcp get notion

# Remove a server
claude mcp remove notion

# (within Claude Code) Check server status
/mcp
```

`claude mcp list` covers every configured server, `claude mcp get` reports on one by name, and `claude mcp remove` deletes one. The `/mcp` command differs from the other three in that you type it inside a Claude Code session.